The BoldTrail plugin for Claude lists tools beyond its contact and communication ones. These include `createTask`, `completeTask`, `getTasks`, `getAppointments` and `coach`. Its search alert tools are `createSearchAlert`, `getSearchAlerts`, `deleteSearchAlert` and `goToSearchAlertsPage`. Its tools for offices and for ponds, BoldTrail's shared lead pools, are `createPond`, `listPonds`, `getPondContacts`, `getNonPondContacts`, `listOffices` and `getOfficeMembers`.